The conversation check behind preserved thinking on the Claude API works by exemption. It applies to models such as Claude Fable 5.2, Claude Mythos 5.1 and Claude Sonnet 5.5 or later, where a `thinking` block's `signature` records the conversation that produced it. A limited set of differences is ignored, such as `cache_control` markers and key order. Every other difference in already-sent content is an edit. Examples that count include whitespace inside a text block, the values in `tool_use.input`, the text of a tool result, and the bytes of an image.